**Exercise: predict the expiry in an EFS bucket**

An Amazon S3 bucket was created with the Terraform setup file for Enterprise Frontier Safeguards (EFS) on Claude Platform. `transcripts_expiry_days` is at its default of 28, and `review_expiry_days` was set to 365. Work out what the lifecycle rules do to each item. A noncurrent version is what a file becomes once expired, replaced or deleted.

**A. A file under `transcripts/`.** It expires after 28 days, and the noncurrent version 3 days later.

**B. A case under `review-cases/`.** The name starts with `review-`, so `review_expiry_days` applies: 365 days, then 365 more as a noncurrent version.

**C. A file under `review-summaries/`.** Both limits apply and the shorter wins, giving 28 days. Its noncurrent version lasts at most 3.

**D. A multipart upload to `media/` that never finished.** A bucket-wide rule aborts it 7 days after initiation. Anthropic's `ingest` role could abort it too: its policy, `anthropic-ingest`, allows only `s3:PutObject`, `s3:AbortMultipartUpload` and `s3:ListMultipartUploadParts` under `slab/`, `media/` and their `safeguards-data/` counterparts, plus `kms:GenerateDataKey` and `kms:Decrypt` through S3.

**E. A replaced object under `safeguards-data/media/`.** The old version expires after 3 days, as it would under `media/`, `slab/` or `safeguards-data/slab/`.

**F. Today's report from `anthropic-safeguards-media`.** This is one of four daily S3 Inventory configurations that list all object versions in Parquet and deliver to the same bucket. It and `anthropic-safeguards-slab` write under `safeguards-data/inventory`; `anthropic-slab` and `anthropic-media` write under `inventory`. Reports in either location expire after 14 days, their noncurrent versions after 3.

**G. An expired object delete marker.** A rule covering the whole bucket removes it.